For programmatic tool calling from a C# application, the Claude API request needs neither `Beta`-prefixed classes nor `client.Beta.Messages.*`. The Anthropic C# SDK offers the feature on its non-beta path. A developer writing it works with three key types: a content block parameter type, `ContentBlockParam`; a tool result type, `ToolResultBlockParam`; and the code execution tool class, `CodeExecutionTool20260120`.